A rules-lookup assistant for board-game cafés mixes two kinds of traffic: demo questions with no payment instructions, and café questions that tell the Claude API to charge the café. Demo calls succeed. Café calls get a 400 with no error code, and the developer wonders whether every call now needs some opt-in.

Only the café calls do. Charging a customer's Claude organization is linked billing, a beta within Claude Platform OAuth, and its `billing_policy` request parameter depends on the `user-profiles-billing-2026-10-01` beta header. Sending `billing_policy` without that header returns `400 invalid_request_error` with no error code. Requests that don't send `billing_policy` don't need the header.

Add the beta header in the code path that builds `billing_policy`, and leave the demo path alone. A missing or invalid field in `billing_policy` gives the same status and type, so check that if the error persists.